A developer tools company wrote its own checker for Anthropic's access records, hard-coded to one entry format. The maintainer plans to add newer formats only when failures appear.

For the Access Transparency transparency log (beta, read through the Compliance API), a self-maintained verifier needs that work done before the log starts writing a new leaf version, the fixed field set behind each entry. Two things are needed.

First are the version's fields. Version `0x02` has the same 11 required fields as `0x01` plus the optional `user_profile_id`.

Second is the rule for which entries to rebuild. The verifier rebuilds an event under each version whose fields include every optional field served as a string, or every version when there is none, and under no other. An event with a `user_profile_id` string is rebuilt only as `0x02`. The event verifies if its inclusion proof matches any rebuilt leaf hash.